Code that parses Security posture results from the Compliance API on Claude Platform can count on at least one security control in each response, found in the `controls` array. Four other fields sit beside it at the top level. To see whether the comments saved with attestations were read, check `comments_status` (for example, `not_enabled`). The evaluation time is in `evaluated_at`, the organization's UUID is in `organization_id`, and the constant `security_posture` is in `type`.